An associate checking a client review document sees a portfolio's exposure listed in several rows, one per bucket, and wonders why Claude did not add some rows together into a tidy subtotal.

The omission follows a rule. In Anthropic's Claude for Financial Advisors plugin, the platform-analytics rules govern figures that a connected third-party platform computes about a portfolio and returns. They tell Claude: "Quote what the platform returns rather than recomputing it." The platform's figure is the one that goes in. When a breakdown comes back split by bucket, Claude is told to quote it row by row as returned and never to re-aggregate the rows into a total of its own. Each row in the associate's document should therefore match a row that the platform sent.